**Q: In TypeScript I create a Claude client with `new Anthropic()`. Same class name in C#, presumably?**

Not quite. In the Anthropic C# SDK, `Anthropic` is the name of the package you install, and the client class is `AnthropicClient`.

The Claude API quickstart adds the package to a new console project called `ClaudeQuickstart`:

```bash
dotnet new console -n ClaudeQuickstart
cd ClaudeQuickstart
dotnet add package Anthropic
```

Inside `Program.cs`, the client is built with no arguments:

```csharp
using Anthropic;
using Anthropic.Models.Messages;

var client = new AnthropicClient();
```

Nothing is passed to the constructor because the SDK reads `ANTHROPIC_API_KEY` automatically, and when that variable is not set it uses the credentials from an `ant auth login` sign-in. Once your request code follows those lines, `dotnet run` starts the program.